Sending a React Email `.tsx` template from the terminal is done through the `--react-email` flag on the Resend platform's command line. The terminal is also where domains, contacts, broadcasts, templates, webhooks, API keys and logs can be managed, alongside sending emails in general. In the Resend plugin listed in the Claude plugin marketplace, these terminal operations are covered by the `resend-cli` skill.